Establishing a helpful fact so that it can be used at summary judgment or trial takes two things in a deposition outline. One is a list of documents, each entered as `[Bates] — [description] — [why it matters]`, where Bates is the number used to cite the document. The other is a sequence of closed questions that leads to the admission. Together they make up the good-fact section in the template of `/deposition-prep`, a skill in Anthropic's litigation-legal plugin (claude-for-legal repository).